`ZoomVideoSDKSessionContext` is the object that the video-sdk/linux skill fills in before joining a session with the Zoom Video SDK for Linux. That skill belongs to the partner-built Zoom plugin in the anthropics/knowledge-work-plugins repository. Its example sets `sessionName`, `sessionPassword`, `userName` and `token`, where the token is a JWT. The filled context is passed to `joinSession` on the SDK object `video_sdk_obj`, and the call returns an `IZoomVideoSDKSession*`.

```cpp
ZoomVideoSDKSessionContext session_context;
session_context.sessionName = "session-name";
session_context.sessionPassword = "password";
session_context.userName = "Linux Bot";
session_context.token = "jwt-token";

IZoomVideoSDKSession* session = video_sdk_obj->joinSession(session_context);
```